**Decision guide: where prompt caching is available and how it is turned on**

Prompt caching reuses prompt prefixes to lower cost and latency. Whether you must do anything to get it depends on which API you call, and which APIs offer it depends on your platform.

*Start with the platform.*

| Platform | Messages API | Managed Agents |
| --- | --- | --- |
| Claude API | Available | Beta |
| Claude Platform on AWS | Available | Beta |
| Claude Models on Google Cloud (Anthropic managed) | Available | Beta |
| Amazon Bedrock | Available | Not listed |
| Amazon Bedrock (bedrock-runtime) | Available | Not listed |
| Claude Models on Google Cloud (Google managed) | Available | Not listed |
| Microsoft Foundry | Available | Not listed |

Every "Available" and "Beta" entry in the table covers all models.

*Then look at the API.*

- **If you call the Messages API,** you opt in. Add `cache_control` at the top level of the request, or place it on the individual blocks you want to mark.
- **If you build on Managed Agents,** there is nothing to opt into, because caching is always on. Entries have a 5-minute lifetime by default, and the session's usage reports the cache reads and writes.

Pay attention to the two Google Cloud offerings, which differ. The Anthropic managed one lists prompt caching for both the Messages API and, in beta, Managed Agents. The Google managed one lists it for the Messages API. A similar split exists between Claude Platform on AWS, which has both, and the two Amazon Bedrock entries, which list the Messages API.